**Q: I thought an organization's Claude Code mod had to sit in a local directory on every laptop. Ours is in a GitHub repository. Do we have to copy it out?**

Not on Claude Code v2.1.324 or later. There, a mod (a plugin that runs code inside Claude Code) from a remote marketplace such as a GitHub repository counts as your organization's when managed settings do all three of these:

1. Set the mod's plugin to `true` in `enabledPlugins`.
2. Declare the marketplace in `extraKnownMarketplaces`.
3. List the mod's id, such as `acme-guard@acme-tools`, in `prependPlugins` or `appendPlugins`.

If you choose `prependPlugins`, also list `sec-default@builtin` to keep the built-in guard, Claude Code's own policy mod. To control when the mod's code changes, pin the marketplace and the mod's entry.